**Reading one conversation from a terminal**

Priya, a platform engineer, has a chat ID from a colleague and wants to see the whole conversation as JSON before she writes any integration code. The Claude Compliance API's Get chat messages endpoint, `GET /v1/compliance/apps/chats/{claude_chat_id}/messages`, fits because it retrieves the message history and file metadata for a specific chat.

She stores the tagged chat ID (it looks like `claude_chat_abc123`) in `CLAUDE_CHAT_ID` and her compliance API key in `ANTHROPIC_COMPLIANCE_API_KEY`, then runs:

```bash
curl https://api.anthropic.com/v1/compliance/apps/chats/$CLAUDE_CHAT_ID/messages \
    -H 'anthropic-version: 2026-10-21' \
    -H "Authorization: Bearer $ANTHROPIC_COMPLIANCE_API_KEY"
```

In this call the key travels as a Bearer token in the `Authorization` header, and the `anthropic-version` header is `2026-10-21`. Because she sends no `limit` query parameter, the full result set comes back in one response.